Amara is writing a small status widget for a newsroom's engineering wiki. She assumes that any list call will hand back a partial result, and she has started building machinery to collect the pieces of her organization's Claude limits.

For the Claude API endpoint `GET /v1/organizations/rate_limits`, she can drop that work. When the optional `limit` query parameter is omitted, every remaining matching entry is returned in a single page and `next_page` is `null`.

The parameter is there for callers who want smaller responses. It sets the maximum number of items per page and ranges from `1` to `1000`. To show five entries at a time, Amara would send:

```bash
curl "https://api.anthropic.com/v1/organizations/rate_limits?limit=5" \
    -H 'anthropic-version: 2026-10-21' \
    -H "Authorization: Bearer $ANTHROPIC_API_KEY"
```

A capped response may be truncated, in which case `next_page` leads to the remaining entries.